HTTPS on port 443, open to the public internet, is what Anthropic needs from a Kubernetes issuer's JWKS endpoint to validate token signatures when no keys are registered inline. A cluster whose issuer is publicly reachable has no need to paste keys into its Claude Platform federation issuer for Workload Identity Federation (WIF). It registers `"jwks": {"type": "discovery"}`. A cluster whose issuer is private uses the other option, fetching the JWKS from inside the cluster and registering it as `inline`.